Base44's core platform changes, the ones touching multiple interdependent parts, had to wait for its top three engineers or a specialist before Claude Fable 5, according to Anthropic's July 2026 customer story. Two bottlenecks were named. Native mobile infrastructure could only be changed by engineers with mobile expertise. The system prompt had hundreds of permutations, varying by whether a user was on a first app or a fifth, was a free user or a subscriber, and by the category and features of the app being built.